**Four needs and the Claude Approvals rule keys that meet them**

To run classifiers on a pull request with no rule hinging on what they answer, list them under `advisory`. To decide whether earlier approvals and classifier answers survive a push that changes the diff, write a condition or a map under `reuse`. Control over who may close a finding raised by a classifier belongs in the `findings` map. To copy keys into a rule from values defined once under the file's `locals`, refer to them as `"@name"` items in a list under `use`. All four are written on a rule in `.claude/approvals.yml`.